A study-abroad advising service lets students ask which documents a university requires and what its application costs. In testing, Claude Sonnet 5.5 gives tidy answers without searching, and an advisor notices that one fee is last year's.

This is a known pitfall. On chat and knowledge-work tasks, Claude Sonnet 5.5 sometimes answers from its training knowledge when a web search would have caught details that have changed, such as what is allowed, required, or charged. It matters most for research and support products, where answers depend on current details.

The fix has two steps. First, remove prompt language that discourages tool use, such as "minimize tool calls." Then, if the product gives the model a search tool, tell it in the system prompt to check specifics that may have changed since training, even when it feels confident.